**We've customised Wrike with our own item types, fields and workflows. Can Claude look those up through the plugin?**

The Wrike plugin for Claude includes three search tools for this. To look up custom item types, it has `search_customitemtypes`. Item custom fields are covered by `search_item_customfields`, and workflows by `search_workflows`. The spelling differs slightly between the first two names: `search_customitemtypes` runs "customitemtypes" together as one word, while `search_item_customfields` has an underscore after "item". All three tools appear on the plugin's listing in the Claude marketplace, and each is a lookup tool whose name begins with `search_`.